**Keeping the previous version of brand voice guidelines**

Regenerating brand voice guidelines is meant to preserve the earlier version as a dated archive. An existing `.claude/brand-voice-guidelines.md` is renamed to `brand-voice-guidelines-YYYY-MM-DD.md`, where `YYYY-MM-DD` is filled in with today's date, and it stays in the same directory. Only then are the fresh guidelines written under the original name. Claude follows this order under the instructions of the guideline-generation skill, part of the Brand Voice plugin by Tribe AI.